**Advisor tool: supported models**

The advisor tool (beta, Claude API) pairs an executor model that does the task with an advisor model that guides it. It supports these models:

- `claude-fable-5-2`, `claude-fable-5-1`, `claude-fable-5`
- `claude-mythos-5-2`, `claude-mythos-5-1`, `claude-mythos-5`, `claude-mythos-preview`
- `claude-opus-5-6`, `claude-opus-5-5`, `claude-opus-5`, `claude-opus-4-8`, `claude-opus-4-7`, `claude-opus-4-6`
- `claude-sonnet-5-6`, `claude-sonnet-5-5`, `claude-sonnet-5`, `claude-sonnet-4-6`
- `claude-haiku-5-5`, `claude-haiku-4-5-20251001`

The chosen executor and advisor must also form a valid pair.